Two weeks of one engineer's time is the estimate for rewriting a warehouse robotics simulator's test suite. The team lead has instead been slicing the job into tiny prompts, repeating the naming rules in each one for fear that an agent would lose track of them.

Claude Fable 5 suits the job as a whole. It is particularly effective at end-to-end work that takes a person hours, days, or weeks. Long-horizon autonomy is one of its improvements over Claude Opus 4.8: it sustains productive output over extended periods, completes multiday, goal-directed runs, and retains instructions strongly across long, complex tasks.

The lead can state the goal and the naming rules and hand over the full rewrite. Because runs this long make blocking impractical, the harness is better restructured to check on progress asynchronously, for example through scheduled jobs.